Many harnesses shorten a Claude API conversation by cutting the middle, leaving the first message and the latest turns exactly as they were. In Python this often pairs two expressions:

```python
summarize(messages[:-k])
messages[-k:]
```

The latest turns' `thinking` blocks then fail the preserved-thinking prefix check unless they sit behind an on-demand compaction block, which needs the `compact-2026-09-04` beta. Without that beta, either strip the thinking, outside any tool round in progress, or use the `drop_block` mismatch mode starting at the compaction. With kind `blocks_removed`, the pattern for this keep-tail or keep-first edit is `tail_kept`.